# How to list remote sessions and page through the results with curl

The Compliance API's List remote sessions endpoint returns metadata for Cowork sessions that run in Anthropic-managed cloud environments.

**1. Send the first request.** The Compliance API key travels as a bearer token in the `Authorization` header:

```bash
curl https://api.anthropic.com/v1/compliance/apps/sessions/remote \
    -H 'anthropic-version: 2026-10-21' \
    -H "Authorization: Bearer $ANTHROPIC_COMPLIANCE_API_KEY"
```

**2. Read the sessions.** They arrive in the `data` array. In the endpoint's example response, identifiers carry a prefix that shows their type: the session `id` starts with `cse_`, `user.id` with `user_`, `claude_project_id` with `claude_proj_` and `scheduled_task_id` with `trig_`. The `organization_uuid` value is a plain UUID with no prefix. Each session also has `updated_at`, the time it was last modified, written as an RFC 3339 timestamp in UTC.

**3. Fetch the next page.** Beside `data`, the response holds `next_page`. Pass that token back as the `page` query parameter:

```bash
curl -G https://api.anthropic.com/v1/compliance/apps/sessions/remote \
    --data-urlencode "page=$NEXT_PAGE" \
    -H 'anthropic-version: 2026-10-21' \
    -H "Authorization: Bearer $ANTHROPIC_COMPLIANCE_API_KEY"
```

**4. Stop at null.** When no rows exist after the current page, `next_page` is null and the listing is complete. Pagination is forward-only, with 100 sessions per page by default and at most 500 through `limit`.

The example token begins with `page_`, but the token is opaque. Do not parse it or store it long-term, because its format may change without notice.